Certain disclaimers and limitations of liability in Anthropic's Consumer Terms of Service are intended to benefit parties other than Anthropic. With effect from April 15, 2024, Anthropic made clear that its affiliates, licensors, distributors, and service providers are intended third-party beneficiaries of those specified clauses. The terms refer to this group collectively as Anthropic's "Providers".